An on-call engineer for a Windows virtual-events app got paged because attendees were rejected the instant they tried to enter a room. No video or audio ever started.

The fast decision tree in the Zoom plugin's Video SDK Windows preflight runbook (anthropics/knowledge-work-plugins) starts with this symptom: "Join fails immediately -> invalid/expired token or session field mismatch." In a Zoom Video SDK integration, the token is the session JWT that the backend generates, and the session fields are `sessionName`, `userName` and role type, which should be resolved before join.

That gives the engineer two places to look. One is whether the backend is issuing a token that is valid and has not expired. The other is whether the session fields have a mismatch. After a fix, the runbook's first quick probe confirms it: token issuance and the join flow succeed once end-to-end.